**Before I block out an afternoon: what should be on my laptop, and what access should I ask for, to install self-hosted Claude Managed Agents on Kubernetes?**

Put five tools on your machine: `helm`, `kubectl`, `docker buildx`, `openssl`, and the `ant` CLI.

Ask for cluster-admin rights or the equivalent. The install creates namespaces, Roles, and a ClusterRoleBinding, which is why it takes that level of access.

Have the database lined up as well. You need PostgreSQL 16 or later that the cluster can reach, because the two Helm charts in the release archive don't include one. You'll connect to that database server as an administrator during the install to create a role and a database, so get that login or bring along the person who has it.